A notebook cell that shows `[*]`, or an "Executing..." status for 1-2 minutes, during a Claude API document request should be left to finish rather than interrupted. Running code and writing a file takes time, usually between 40 seconds and 2 minutes. A sensible order of work is a minimal example first and more complexity step by step. This advice comes from the October 14, 2025 Claude Cookbook Python notebook on Skills, the beta feature that gives Claude packaged instructions and code for creating files.